**The `cmek` field**

`cmek` is the customer-managed encryption key control in Google-managed project data controls, a beta Claude API object for Claude on Google Cloud's Agent Platform. It describes the key in your Google Cloud KMS that is set for each region. The control covers two kinds of request from the project: those that name no user profile, and those that name a user profile with no key of its own for the project. Its schema is `BetaGoogleManagedProjectCMEKControl`.